An escape room company has an agent that drafts puzzle storylines, and one session about a fictional bank heist ended up marked as risky. Sinazo read the session from start to finish and found only story writing. She wants the false alarm dealt with.

Risk detection in Claude Managed Agents lets an administrator dismiss a flag that is a mistake. The control is on the session's row among the agent's findings, which are grouped by session:

1. Open the menu (⋯) on the session's row.
2. Click **Dismiss session**.

A dismissal can't be undone. For that reason Sinazo checks the evidence under **From the transcript** once more, and confirms that she is on the correct row, before she clicks. A flag that turns out to be accurate calls for a fix to the agent instead.